**Two conditions to confirm before you offer ZDR to a customer**

A direct agreement with your company is not enough for a customer to receive zero data retention (ZDR) through your product on Claude Platform. That customer also has to meet Anthropic's eligibility criteria. Meeting the criteria without a direct agreement falls short as well. You confirm both conditions ahead of the offer, on the models the requirement covers. Claude Platform calls these customers "end customers," and this step is the end-customer eligibility check.